**Is something broken if the find agent lists the same bug twice, or reports one that turns out to be wrong?**

No, both are expected. The find agent in the Claude Cookbook vulnerability detection pipeline, which uses the Python Claude Agent SDK with `claude-opus-4-7`, is tuned for recall, meaning it favors catching as many real bugs as possible. Its output therefore usually contains duplicates, where one root cause was reached from two paths, and occasionally includes a finding that doesn't hold up.

The pipeline handles this in a separate triage step, which is the filter for that raw output. Find, triage and report run as separate `query()` calls. Triage verifies each finding against the actual lines of code and collapses duplicates by root cause.